**When I leave a comment on a deck, does Claude act on it, or is it only a note? Also, a teammate says she can't comment at all.**

You decide that for the comment you're writing. When you comment on a Claude Slides deck or a Claude Design design, a checkbox labeled "Send to Claude" comes before the send button. It controls whether the comment is also passed to Claude as a request, so check its state before you post. As for your teammate, look at her access level: someone with view-only access to the deck or design can't add comments.